**Our agent executes any tool call it finds in Claude's content. If only part of a `schema_enforcement_failed` response is off, can we salvage the rest?**

No, throw the entire response away. In the Claude Messages API, `schema_enforcement_failed` is the stop reason that, on models later than Claude 5.5, can report the rare case where output from structured outputs or strict tool use doesn't match your schema. Tool calls in such a response must not be run.

That means your agent should look at `stop_reason` before it executes anything. In Python:

```python
if response.stop_reason == "schema_enforcement_failed":
    return None  # discard; run no tool calls
```

What your application does after discarding is up to you, as long as nothing from that response gets used.